# How an Elicitation hook responds in Claude Code

An MCP server sometimes needs input from the user in the middle of a task. That request is called an elicitation, and Claude Code normally presents it as an interactive dialog. The `Elicitation` hook event runs when the request arrives, and a hook registered for it has four options: answer for the user, decline, cancel, or step aside.

The first three options share one mechanism. The hook exits with code 0 and prints a `hookSpecificOutput` object that contains an `action`. Claude Code passes that answer to the MCP server, and the dialog never appears.

| Goal | Hook output | What the server gets |
| :- | :- | :- |
| Answer | `"action": "accept"` plus `content` | `accept` with that `content` |
| Decline | `"action": "decline"` | `decline` |
| Cancel | `"action": "cancel"` | `cancel` |
| Step aside | Nothing, exit code 0 | The user's answer from the dialog |

In an answer, `content` holds the form field values, keyed by the property names in the request's `requested_schema`. A form whose schema defines a `username` property is answered like this:

```json
{
  "hookSpecificOutput": {
    "hookEventName": "Elicitation",
    "action": "accept",
    "content": {
      "username": "alice"
    }
  }
}
```

A refusal is shorter:

```json
{
  "hookSpecificOutput": {
    "hookEventName": "Elicitation",
    "action": "decline"
  }
}
```

Two limits apply. Requests can also arrive in URL mode, which is used for browser-based authentication. Returning `accept` for one of these skips the dialog, and as a result the URL is never opened. Also, three JSON output fields have no effect on this event: Claude Code drops `reason`, `systemMessage`, and `continue` from an Elicitation hook's output, no matter which `action` accompanies them.